# Review Comments on a Draft Claude Enterprise Rollout Configuration

The draft under review has three items:

1. Default model: the most capable one, at a high effort level, for all members.
2. Cost guidance: published in a separate policy document.
3. Routine report prompt: members copy it into each new chat.

**Comment on item 1.** This default is the most expensive configuration available, and it will carry most of the organization's usage, because most members never touch the model picker. Set a mid-range model as the default, either organization-wide or per role, and cap the effort level that a role can use for its routine work. Those two changes shift more spend than most adjustments to spend caps.

**Comment on item 2.** Members would have to go and find that document. Organization instructions arrive inside the conversation, at the point where cost is incurred. Consider moving these three points into them:
- Keep answers to the short version unless the member asks for more.
- Work from the files the task needs, not everything attached.
- Reserve the highest effort for work that needs it.

Do not count on these as enforcement. Organization instructions are soft steering that can shape Claude's output, and they are not a hard limit.

**Comment on item 3.** Turn the prompt into a skill, a reusable customization that loads only when a task calls for it. That costs fewer tokens, the text chunks in which consumption is measured, than sharing the prompt again each time, and it is more consistent.